Which deals to do is a decision that stays with people in the operating model Anthropic sets out for investment firms, and so do judgment and market view. Claude's share in the same function covers diligence checks, what-ifs and the morning brief. Anthropic's guide "The AI investment firm" describes this split for the front-office seat it names portfolio management and deals.